Raj often remembers to prepare only when the meeting reminder pops up, leaving no time to do it. He wants each briefing waiting before his day starts. A scheduled task in Claude Cowork does this. He either asks Claude to set one up or opens Scheduled in the sidebar, and his customized `/call-prep` skill then builds a sheet each morning for every external call on his calendar. His request reads:

```
Set up a scheduled task for every weekday at 7:30am: run /call-prep for each external meeting on today's calendar and write each sheet to the matching account's calls folder under Accounts.
```

The result is an active task, such as "Morning call prep," that runs every weekday at 7:30 AM and writes each sheet to the account's calls folder.